Owners and the Primary Owner of a Claude Enterprise organization are the people Anthropic says can view the one-page comparison of their Claude security settings with its recommendations. Holding either role lets a person go to Organization settings and open that page, which is called the security center and was introduced as a beta in November 2026.